`invalid_tool_input` and `invalid_request_error` (on `tool_choice`) are the two common errors in programmatic tool calling, the Claude API feature that lets Claude's code call your tools via the code execution tool (`code_execution_20260120` or later). The first signals invalid parameters passed to the code execution tool, and it appears as the `error_code` on a `code_execution_tool_result` error block within the response. The second is an HTTP 400 error response, returned when `tool_choice` names a tool whose `allowed_callers` does not include `"direct"`.